How does an agent get a second opinion before its current turn has ended? Claude Managed Agents supports this by giving the session, which is one run of the stored agent, a model to consult in the middle of the turn. The developer enables it with an entry nested in `multiagent` that specifies a `model`:

```
advisor: {type: "enabled", model}
```

The model configured this way is called the advisor.